Moving everyone to a newer model version

Months ago, Hannah fixed the exact model versions for her company's Claude Code deployment on Google Cloud's Agent Platform. Her pilot group has now approved Opus 4.8, and she is drafting an email asking each developer to type the new ID by hand.

The email isn't needed. Her deployment uses pinned models, meaning environment variables map each alias to a version-specific ID. To upgrade users on a third-party provider, she updates those variables and redeploys. They are `ANTHROPIC_DEFAULT_OPUS_MODEL`, `ANTHROPIC_DEFAULT_SONNET_MODEL`, `ANTHROPIC_DEFAULT_HAIKU_MODEL`, and `ANTHROPIC_DEFAULT_FABLE_MODEL`.

For this upgrade she changes one value:

```bash
export ANTHROPIC_DEFAULT_OPUS_MODEL='claude-opus-4-8'
```

After she redeploys, the `opus` alias maps to Opus 4.8. Claude Code reads environment variables at startup, so sessions already open need a restart, and developers can confirm their current model with `/status`.